**Q: I'm a bit nervous about pushing a big spreadsheet into our TRES address book. My understanding is that I get to see what's going in and approve it first. Is that so?**

Yes. Once the rows are validated and filtered, the tres-import-contacts skill in the TRES Finance plugin for Claude Code tells Claude to report four things: the total rows in the file, the rows skipped because the name was blank, the rows to import, and any duplicates found. Claude is then to show a preview table of the first 10 rows that will be imported, with the address, name and tags for each, and ask you to confirm before proceeding.